After an acquisition, the developer of a pet-grooming booking app learns that the new parent company standardizes on AWS and Google Cloud. The app's newsletter agent revises drafts until a checker approves them, and the developer fears having to rebuild that loop by hand.

The loop is the outcomes feature of Claude Managed Agents, where an automatically provisioned grader scores the artifact against a rubric and hands feedback to the agent. It is available on Claude Platform on AWS and on Claude Models on Google Cloud (Anthropic managed), with the same beta status that it has on the Claude API. Neither platform lacks the feature, and neither has moved it out of beta. On all three, the developer uses the Managed Agents API, which supports all models there, with the required beta header `managed-agents-2026-04-01`.